A developer at a university library has been asked to write a short planning note. His team uses Claude in Microsoft Foundry hosted on Azure, and his manager wants to know which tools they should learn about and how they would tell whether their configuration is right.

He can base the note on the on-demand webinar "Claude in Microsoft Foundry: Tool Integrations in Practice." It covers five tools and how each works on Claude in Microsoft Foundry hosted on Azure:

1. Tool search
2. The MCP connector
3. Web search
4. Web fetch
5. Structured outputs

The webinar addresses his manager's second question as well, since it explains how to confirm that a setup is correct. The featured speakers come from both companies: Amanda Wong, Applied AI at Anthropic, and Haoran Cheng, Product Manager at Microsoft.